**Q: We've used the `otlpContentCapture` device key for a while. I just saved the Content capture checkboxes too, and Cowork events now have less in them. What happened?**

Sessions that follow both settings carry only the content that both include, so a category your devices' keys list drops out when the saved selection omits it. When you save a **Content capture** selection in **Organization settings > Data and privacy**, include each category that your devices' keys list. Otherwise Cowork sessions from those devices send your OpenTelemetry collector less content than before.

One category can't be matched this way. The key's `toolContent` category has no checkbox, so any saved selection leaves it out. Cowork monitoring is available on Team and Enterprise plans.